**Q: When I pick a built-in model constant in the Swift package for Apple's Foundation Models, must I also describe what that model supports?**

Not for a compiled-in constant. In Claude for Foundation Models (beta), each such `ClaudeModel` constant already includes the capabilities of the model it names, meaning what the model accepts: sampling parameters, effort levels, adaptive thinking, structured output and image input. The package relies on that to decide which request fields to send. The constant's name follows the API model ID, so `.opus5` refers to `claude-opus-5`:

```swift
ClaudeLanguageModel(name: .opus5, auth: auth)
```

Here `auth` is the credential value you configured. Declaring capabilities yourself is only for IDs that have no constant.